Microsoft Entra ID tokens are one of the two ways to authenticate to Claude in Microsoft Foundry, and API keys are the other. Entra ID authentication lets you manage access with Azure role-based access control and integrate with your organization's identity management. It is also the method to use with Claude Mythos models in Foundry, in place of an API key.